**Q: Can I treat a scheduled run's success status as proof that the agent did the job? I want to tell my team "weekly summary done" based on it. This is self-hosted Claude Managed Agents.**

Don't rely on it for that. Each run of a scheduled deployment starts a new session, and the run counts as a success the moment that session starts. A model call can fail afterward and the run is still recorded as successful.

So the status tells you that the server launched the session, and nothing about whether the weekly summary was produced. Read the session history to confirm that the agent finished the work before you report it as done.